**Our company reaches Claude through Amazon Bedrock. I assumed the Office add-ins would still let Claude move data from Excel into Word, since it's the same Claude. Am I wrong?**

For that feature, yes. Working across Microsoft 365 apps, where Claude reads from one app and edits another through the Excel, PowerPoint, Word, and Outlook add-ins, is available only when you sign in directly with your Claude account. A Bedrock connection doesn't support it. The same restriction applies to Google Cloud Vertex AI, Microsoft Foundry, and LLM gateways. To have Claude carry Excel data into a Word document in one conversation, sign in to the add-ins with a Claude account on a Pro, Max, Team, or Enterprise plan.